# Code review: a Python summary of Compliance API settings updates

This function describes one entry from the `updates` array of a `ClaudeOrganizationSettingsUpdated` activity returned by the Compliance API's `GET /v1/compliance/activities`:

```python
def describe(update):
    before = "allowed" if update["previous_value"] else "blocked"
    after = "allowed" if update["current_value"] else "blocked"
    return f'{update["type"]}: {before} -> {after}'
```

**Missing fields.** `current_value` and `previous_value` are optional, so direct indexing can raise `KeyError`. For the types below they are booleans or null, which gives three states and not two.

**Reversed names.** Some settings are restrictions. `claude_code_personal_environments_disabled` tracks the Claude Code setting that stops members from creating personal Anthropic-hosted environments, so printing "allowed" for `true` is backwards. The same applies to `claude_science_cloud_execution_disabled`, whose setting keeps Claude Science from running code in Anthropic-hosted cloud environments.

**Null differs by type.** For `claude_science_cloud_execution_disabled`, a null `previous_value` says that the setting was not set and Claude Science was therefore unrestricted by it. For `claude_code_self_hosted_environments_enabled`, the Claude Code self-hosted environments setting, a null or absent `previous_value` says that it was not set and the default, off, applied.

**On is not a guarantee.** `cowork_auto_mode_by_default_enabled` tracks "Start new tasks in 'Automatically approve' mode". Off means that new tasks don't begin in that mode by default. On, like unset, leaves the outcome to Anthropic's default.

The revision prints raw values and attaches a note only where the meaning of null is defined:

```python
NULL_BEFORE = {
    "claude_science_cloud_execution_disabled": "not set, no restriction",
    "claude_code_self_hosted_environments_enabled": "not set, default (off)",
}

def describe(update):
    kind = update.get("type")
    before = update.get("previous_value")
    if before is None:
        before = NULL_BEFORE.get(kind, "null")
    return f'{kind}: {before} -> {update.get("current_value")}'
```